# Troubleshooting: 400 and 404 from Get Plugin when using `organization_id`

This entry covers `GET /v1/organizations/plugins/{plugin_id}` in the Claude Plugins API, which is available to Claude Enterprise organizations only (not Claude Platform/Claude Console organizations, and not those with HIPAA readiness enabled). The `organization_id` query parameter selects which organization to read.

**The response is a 400.** Look at the format of the value. The parameter takes an organization's UUID or its `org_`-prefixed ID, and anything that is neither is rejected with a 400.

**The response is a 404 although the value is well formed.** Three causes tied to `organization_id` are worth checking:

1. *The organization is not a child of the key's parent.* Even a key allowed to read across organizations reaches only children of its own parent.
2. *The Plugins API is not available in the target organization.* A correctly named child still returns 404 in that case.
3. *The key is not allowed to read other organizations.* Only a `read:org_audit` or `read:compliance_org_data` key created for all of a parent's linked organizations can do so. Every other key is confined to passing its own organization's ID, and a different ID yields 404.

**The request has no `organization_id`.** The parameter is optional in general, with one exception: when the key has no organization of its own, every call must include it.

**Headers to verify while you are there.** Omitting `anthropic-beta: ce-plugins-2026-09-01` is not a mistake, because that header is accepted but not required. A request without it, however, has to carry `anthropic-version`.